When an elevator fault stumps a technician on site, the maintenance company's operations director wants that technician to pull out a phone and get live help from a senior colleague. He asks his developers how such an app is usually structured.

"Enterprise field collaboration" is the scenario that describes it. It is the fourth high-level scenario in the React Native reference of the Video SDK skill in the Zoom Plugin, a partner-built Claude plugin for planning, building and debugging Zoom integrations in the anthropics/knowledge-work-plugins GitHub repository.

According to the reference, operators join task sessions on mobile. The app uses helper modules for audio/video controls and for remote assistance patterns. Applied to this company, each technician is an operator who joins a session for the repair task from a phone, and the developers rely on helper modules for the audio and video controls and the remote assistance.